**How do I keep a Claude Code SubagentStop hook from running on events where `agent_type` is empty?**

Name the agent types in the matcher. A matcher that names types, such as `Explore`, doesn't match an empty `agent_type`. That empty value shows up when one of Claude Code's internal agents finishes, for example after a `/btw` side question, in a session that runs without an agent name.

These matcher forms do run on empty-type events:

- no matcher at all
- `""`
- `"*"`
- any regular expression that matches an empty string

Pick one of those four when you want the empty-type events included, and a named type when you don't.